Inside a Jupyter notebook, an analyst at a furniture retailer sorts customer reviews with Claude Opus 4.6 on Amazon Bedrock. Her team runs its Claude workloads through US regions, and she has been assembling signed HTTP requests by hand to match.

Anthropic's Python SDK provides `AnthropicBedrock` for the `bedrock-runtime` endpoint. Give it a US region and a model ID with the `us.` prefix, which selects the US regional endpoint (CRIS):

```python
from anthropic import AnthropicBedrock

client = AnthropicBedrock(aws_region="us-west-2")

message = client.messages.create(
    model="us.anthropic.claude-opus-4-6-v1",
    max_tokens=256,
    messages=[{"role": "user", "content": "Is this review positive? 'The sofa legs wobble.'"}],
)
```

The SDK version matters here. The latest release sends API version `2026-10-21` by default, which models numbered 4.6 or lower don't support on Bedrock, so requests can fail with a 400 error. Install the earlier major version with `pip install -U "anthropic[bedrock]<2"` and pin it.